`invalid_request_error` with HTTP status 400 is the Compliance API's response to an unusable `anthropic-version` header. Anthropic's Compliance API returns it in two situations: the header is sent with an empty value, or the value is not one of the available API versions. The rule is uniform across `/v1/compliance/*`, so no endpoint accepts a blank or unavailable version. Setting the header to an available version such as `2026-10-21` avoids this cause of the error.